**Transitioning from an App Store subscription to a direct Claude subscription**

The transition from an App Store subscription (iOS or Android) to a direct Claude subscription takes two steps. First, the user cancels the App Store subscription. Then, once the current subscription term ends, the user resubscribes with a direct subscription. App Store subscribers cannot use promotions at this time, but switching is no guarantee of eligibility, because Claude promotions are generally limited to first-time paid plan users and past paid subscribers are ineligible.